Desktop scheduled tasks are Claude Code's local scheduled tasks. They run on your machine and have access to local files, so they fit scheduled work that depends on files stored on your own computer. They are a separate feature from cloud scheduled tasks (formerly routines, in research preview in Claude Code), which run in the cloud from a saved prompt, one or more repositories, and a set of connectors.